**`tunnel_id` on `anthropic_beta_tunnel_certificate`**

`tunnel_id` is a required String argument of `anthropic_beta_tunnel_certificate`, the Anthropic Terraform provider's resource for a CA certificate attached to a tunnel. Its value is the ID of the tunnel, in the form `tnl_...`. The argument cannot be updated in place. Changing it makes Terraform replace the certificate resource, which means destroying it and re-creating it.

```terraform
tunnel_id = anthropic_beta_tunnel.example_beta_tunnel.id
```